**Self-check: alarm or expected behavior? Four Claude API user profile situations**

A user profile represents one end customer, and its `uprof_` ID travels in the `anthropic-user-profile-id` header. Decide whether each situation signals a defect before reading the answer.

**1. A cleanup script finds two user profiles for a customer created during a network slowdown.**
Expected. The SDK can retry a create call that times out, which can leave a second profile. Keep using the ID that the response returned. The extra profile causes no harm and can be deleted.

**2. You start sending a `passthrough` ID, the type for a company that buys API access from you, and a conversation already in progress loses its earlier thinking blocks.**
Expected. After a switch to or from a `passthrough` ID, the API can drop those blocks, just as it drops blocks from another account. Keep sending the ID.

**3. Six hours after launch, a usage report grouped by `user_profile_id` lacks some of the morning's traffic.**
Within limits. The report comes from the Usage and Cost Analytics API, which is in beta, and is available on the Claude API and Claude Models on Google Cloud (Anthropic managed). Data typically shows up within 4 hours but can take up to 24. Widening the range isn't the fix, since a long range can time out and includes traffic from before you sent IDs.

**4. The same report has customer rows, yet the `null` row still shows usage.**
Undetermined. That row covers usage that named no user profile, and it also counts usage that isn't a request, such as code execution container time. Add `product` as a grouping, disregard rows whose `product` is `null`, and examine what remains.